Three questions give a fast reading on a Zoom Meeting SDK Web Component View app. Do initialization and authentication succeed before the app tries to join or start a meeting? Does that join or start flow finish once on the target platform, free of stale state? Do the core audio, video and share controls respond to the events expected of them? These tests form step 6, "Quick Probes", of the preflight runbook in the Zoom plugin for Claude from Anthropic's knowledge-work-plugins repository.